**Q: I'm pretty new to AI coding tools and honestly a bit nervous about one changing my project behind my back. Can I make Claude Code check with me before every single thing it does?**

Yes, use Manual mode. It is one of Claude Code's permission modes, the settings that decide how much oversight you keep, and you reach it by pressing Shift + Tab to cycle through the modes. In Manual mode, Claude asks your permission each time it wants to edit a file or run a command. That makes it the fit for someone who wants to stay in the loop at every step. Auto-accept mode and Auto mode both let some actions go through without asking you.